**Using MCP task methods without declaring the extension**

Suppose an MCP client never declares the `io.modelcontextprotocol/tasks` extension in its capabilities, yet asks for task notifications on `subscriptions/listen`. The server MUST refuse with a JSON-RPC error. The same obligation covers a `tasks/get`, `tasks/update` or `tasks/cancel` request from that client. In each of the four cases the error is Missing Required Client Capability, code `-32021`. The rule belongs to SEP-2663, the proposal created 2026-04-27 that defines tasks (asynchronous handles for tool calls) as an extension. Being Final, it omits later protocol changes, which the current specification covers.